**Why Claude may still answer direct messages in a disconnected workspace**

Claude can go on replying in one-to-one Slack direct messages for a while after the workspace is disconnected from Claude Tag, then stop. These conversations use the member's own connected Claude account, and they end when the background deletion that follows a disconnect removes the link between the member's Slack and Claude accounts. Provided the Claude app is still installed in Slack, the member regains direct messages by reconnecting their account.